**Q: Why didn't the law-student plugin's setup ask who my professors are?**

The omission is deliberate. The `/law-student:cold-start-interview` skill in Anthropic's claude-for-legal repository tells Claude not to ask for a professor's name, on the grounds that typing it in at setup is friction that adds no calibration signal. The plugin can still use the name. If it appears on a past exam or syllabus you upload, the plugin picks it up from there. The materials request says so directly: "Professor names on past exams help me match patterns — if the professor's name is on an exam you upload, I'll use it. You don't need to type it."